The product owner of a gym chain's Android app asks a simple question in sprint planning: when a member taps a link inside the embedded Zoom assistant, where does the app get to decide what happens to it? The lead developer finds the answer in the `virtual-agent/android` skill of the partner-built Zoom plugin, published in Anthropic's knowledge-work-plugins repository.

According to that skill, an Android app that embeds Zoom Virtual Agent in a WebView applies its URL policy, meaning its rules for handling links, via `shouldOverrideUrlLoading`. Multi-window callbacks can be used alongside it, and the skill describes them as optional.

This is the last of four steps in the skill's integration model, after hosting the campaign URL in the WebView, injecting `window.zoomCampaignSdkConfig`, and registering the JavaScript bridge. The developer plans the link rules around `shouldOverrideUrlLoading` and treats the multi-window callbacks as a separate, optional ticket.